**Reconciling costs for one session that I tagged myself, and some of it seems to be under `null`. How is that possible?**

A tag on the chat or session doesn't guarantee that all its usage is reported with that tag. In the Usage and Cost Analytics API (beta, header `analytics-usage-cost-2026-08-24`), `tags.claude_apps` holds chat and session tags, and tagged work can still show `null` in three cases:

- The app didn't send the tag along with some of the usage.
- Part of each claude.ai Research run's cost has no value, even when the chat has a tag.
- The usage was in a project with no value for the tag. This holds even if the chat or session had a value before it moved into that project.

All three are expected.